**Status guide: StubHub's AI work that was live, in trial or planned**

StubHub's AI efforts stood at three different stages when Anthropic published its case study of the company.

**In operation: customer support.** This was StubHub's primary use of Claude. An AI virtual assistant powered by Claude was handling an increasing share of customer issues end-to-end, in any language and around the clock. Its work included tracking orders, retrieving event information, assisting with ticket access and resolving policy questions.

**In trial: Claude Code.** StubHub's engineering team was trialing Claude Code to help developers write, edit and fix code. The case study reports a trial and gives no results for it. Taken together with the support assistant, the trial illustrates what the case study terms StubHub's dual AI approach, which aims to increase employee productivity while transforming customer experiences.

**On the roadmap: discovery and buying.** StubHub envisioned AI changing how fans discover and experience live events. Four items were listed as roadmap plans:

1. intuitive search that understands user intent
2. AI-powered event discovery
3. dynamic pricing tools
4. intelligent buying assistants

These four are presented as future work and not as shipped features.

**StubHub's stated outlook.** Timothy Addison, Engineering Org Chief of Staff at StubHub, said: "We see our collaboration with Anthropic expanding across our entire business." He described the work to that point as "just the beginning."